The `max` effort level of Claude Opus 4.7 squeezes out additional performance on genuinely hard problems, Anthropic says, but it shows diminishing returns and is more prone to overthinking. Anthropic's April 16, 2026 guidance for Claude Code advises using it deliberately. The examples given are testing the model's maximum ceiling in evals (evaluations) and uses that are extremely intelligence-sensitive and not sensitive to cost.